# Comparison: outgoing letter versus internal work product in demand-draft

The demand-draft skill in the claude-for-legal litigation-legal plugin handles three files for each demand, all in the `demand-letters/[slug]/` folder. They differ in audience and in marking.

| File | Role | Audience | Privilege header |
|---|---|---|---|
| `intake.md` | Completed intake that the skill loads | Internal | Yes |
| `draft-v[N].docx` | The demand letter, written with the docx skill | Counterparty | No |
| `checklist.md` | Post-send checklist | Internal | Yes |

The header in question reads `PRIVILEGED & CONFIDENTIAL — ATTORNEY WORK PRODUCT — PREPARED AT THE DIRECTION OF COUNSEL`. It stays off the letter because the letter is an external deliverable sent to the counterparty, while the other two files are internal work product.

The letter reaches its file only after review. Once the pre-draft gate is done, the skill picks a template: a seed doc if the plugin's `CLAUDE.md` supplies one, or else a soft template for that type of demand. Claude drafts in chat and iterates until the user approves, and then the .docx and the checklist are written.

An outside audience also raises the standard for quotations, since the skill reasons that the counterparty will test every quoted line. Quotation marks are reserved for cases where Claude has the exact passage, whether the words belong to the counterparty, their counsel, a witness or a document. Otherwise Claude is to paraphrase and insert a placeholder such as `[verify exact quote — email cite pending]`, and every `[verify exact quote]` has to be flagged in the reviewer note before the letter goes out. The skill calls a misquoted contract provision the fastest way to lose credibility with opposing counsel.